Moving a linked cloud account means transferring an AWS account, Google Cloud project, or Azure subscription from one Anthropic organization to another. You can't make that move yourself in Anthropic's Verification Portal. Ask your Anthropic account team or Anthropic support to do it. Those two contacts also take requests to unlink an account. Because the move is out of your hands, check the organization name at the bottom of the portal's sidebar before you link.